**Worked example: a messy export folder in Claude for Manufacturing**

Suppose a plant uses Claude for Manufacturing, Anthropic's plugin in the `claude-plugins-official` repository, and runs its `data-consolidate` skill. That skill reads a folder of scheduled exports plus any connected systems, joins the records on identifiers such as part number, lot and supplier, and returns one workbook with a report of the records that did not match. In this hypothetical run, four things are wrong with the data. The plugin's README has a rule for each.

1. *One export stopped running three weeks ago.* The rule is "Freshness is a headline." The user is told about the stale export at the top of the output, not in a footnote.

2. *A quantity in one file cannot be read.* The "No invented numbers" rule applies. The figure is reported as unreadable, and no guess takes its place.

3. *A lookup comes back with nothing in it.* The same rule covers this case: an empty result is reported as empty, never as zero.

4. *Some records need correcting.* The plugin proposes the correction and shows it to the user, and it applies the change only once the user approves. In the README's words, "Coding a fix and applying it are two separate decisions." If the user looks at the proposal and does not say yes, the plant's data stays as it was.

The first three cases concern what the user is told about the state of the data, and the fourth concerns what the plugin may alter. These are the README's own commitments for a project that it describes as a reference implementation, provided AS IS and without warranty.